If a custom transport seems to be ignored by the Anthropic Python SDK, check whether a proxy was configured on the same HTTP client. Requests take the proxy route and skip the transport whenever both settings are present. This applies to the `proxy` and `transport` arguments of `DefaultHttpxClient`, the class that you import from `anthropic` to customize how the SDK sends its HTTP requests.